An airline crew-training tool has uploaded its manuals to Claude Platform, some as PDFs and some as text files, and stored the identifier returned for each. Next, trainees should see which passage supports each answer, ideally through one code path for both formats.

Claude API citations work with files uploaded through the Files API, and the `document` block has the same shape for plain text and PDF. Its `source` has type `file`, and `file_id` is the `id` that the upload returned. With the Python SDK:

```python
import anthropic

client = anthropic.Anthropic()

cited_response = client.messages.create(
    model="claude-opus-5-6",
    max_tokens=1024,
    messages=[{
        "role": "user",
        "content": [
            {
                "type": "document",
                "source": {"type": "file", "file_id": file_id},
                "citations": {"enabled": True},
            },
            {"type": "text", "text": "How long is the pre-flight briefing?"},
        ],
    }],
)
```

Text files come back cited by character indices, and PDFs by page numbers.